No organization can send unlimited traffic to the Claude API or run up an unlimited monthly bill. The API has to manage its capacity and prevent misuse, so it caps usage on two timescales. Per minute, it restricts the number of requests and the number of tokens; those caps are called rate limits. Per month, it restricts the cost of API usage; that cap is called a spend limit.